**How to add a status line to Claude Code**

A status line is text below the Claude Code prompt that is rendered by a command you supply. It can carry context such as the model, the cost or the git branch. Nothing appears there by default, because the `statusLine` setting starts unset.

1. Install `jq`. The command below depends on it and runs in a shell.
2. Choose a settings file. User (`~/.claude/settings.json`), project (`.claude/settings.json`), local (`.claude/settings.local.json`) and managed settings all accept the key.
3. Add a `statusLine` object whose `type` is `"command"` and whose `command` is a string:

```json
{
  "statusLine": {
    "type": "command",
    "command": "jq -r '\"[\\(.model.display_name)] \\(.context_window.used_percentage // 0)% context\"'",
    "padding": 2
  }
}
```

This command prints the model's name followed by context usage, and `padding` adds two characters of horizontal spacing.

4. Adjust the optional fields as needed:
   - `padding` sets the spacing, counted in characters.
   - `refreshInterval` re-runs the command periodically. It is a number of seconds, and the minimum is `1`.
   - `hideVimModeIndicator` is a Boolean that hides Claude Code's built-in vim mode indicator, for scripts that render `vim.mode` themselves.

Two other settings can prevent your command from running. If `allowManagedHooksOnly` is on, or if `disableAllHooks` is set anywhere outside managed settings, Claude Code runs only the `statusLine` value from managed settings, which are the settings your organization deploys.